**How to extract typed fields from an ad's text and image with Claude**

This procedure follows the extraction stage of the Claude Cookbook content moderation pipeline ("Content policy enforcement with Claude", August 13, 2026), using the Anthropic Python SDK.

1. **Limit Claude's job to observation.** The system prompt tells it to report and not to rule. The policy decision comes later, from a rule engine.

2. **Build the output schema.** Combine the extraction schema with the ruleset's derived fields, meaning the fields that need the model's judgment. Each derived field is an ordinary schema field whose description begins with `JUDGMENT:`.

3. **Enforce the schema with structured outputs**, sending the image and the text prompt in one message:

```python
response = _client().messages.create(
    model=EXTRACTOR_MODEL,
    system="You extract facts. You decide nothing about policy; report only what you observe.",
    messages=[{"role": "user", "content": [image_block, {"type": "text", "text": prompt}]}],
    output_config={"format": {"type": "json_schema",
        "schema": build_extraction_schema(schema, derived_fields)}},
)
```

4. **Call the pipeline's wrapper**, which handles the submission's text, targeting metadata and creative image together. `active` is the ruleset in use.

```python
submission = {
    "headline": "Get up to $1,500 in bonus bets",
    "body": "New BetPeak members get up to $1,500 in bonus bets on signup. 21+.",
    "brand": "BetPeak",
    "targeting": {"min_age": 21, "geo": "US-NJ"},
}
fields = extract_fields(submission, schema, active.get("derived_fields", {}), image_path=img_path)
```

5. **Read the typed result.** For this fictional sportsbook ad, the guide's run returned `ad_category: "gambling"`, `age_gate_shown: 21` and `disclaimer_text: "Gamble Responsibly."`, among other fields.

6. **Interpret nulls correctly.** In this pipeline `null` is reserved for "genuinely can't tell" and never stands for "didn't bother".